**Tools, deep research tools and skills in the ZoomInfo plugin for Claude: a comparison**

The ZoomInfo plugin for Claude offers three kinds of capability, and its marketplace listing describes each one differently.

| Capability | What it does |
|---|---|
| ZoomInfo tools | They search, enrich, match, surface signals and recommend contacts. |
| Deep research tools | They blend ZoomInfo data with the user's own data. |
| Pre-built skills | They chain tools into finished go-to-market (GTM) jobs. |

The first kind consists of the tools that Claude orchestrates. With them Claude can search companies and contacts, and it can enrich either one with firmographics (descriptive company data) and verified contact details. Other tools find lookalikes through machine learning (ML) similarity matching, surface buyer intent and real-world business scoops, and return AI-ranked contact recommendations.

Deep research tools differ in the data they draw on. The listing says that they "go further," because they combine ZoomInfo data with the user's own CRM (customer relationship management system), conversation history and other high-value data sources.

Skills differ in scope, since a skill strings tools together until a whole job is done. Examples include account research, a map of the buying committee, TAM (total addressable market) sizing, account and lead scoring, meeting preparation, and analysis of a competitor or a tech stack.

For the plugin as a whole, the listing claims that Claude works from ZoomInfo's resolved context graph. The stated result is that answers rest on the user's live business-to-business (B2B) reality instead of generic guesses.